**Five minutes to move a refused turn to another model**

A developer has 5 minutes to resend a refused request so that a different model handles the turn. The resent request carries the refusal's token in `resumption.token` and omits the `fallbacks` field. Its `model` cannot be arbitrary: only a model permitted for a fallback credit retry qualifies. This procedure is part of the Resumable Messages beta on the Claude API (`resumption-2026-10-08`), and it is open when the refusal reports `stop_details.resumption.type` as `available_on_other_model`.